**Q: How do I sign in to the AthenaHQ plugin for Claude, and how much will it be able to see once I do?**

There are two ways to authenticate: AthenaHQ OAuth or an API key. After that, access is limited to the organization and websites available to the AthenaHQ account that was authenticated. A website that the account cannot reach is therefore outside the plugin's reach too. Within those bounds, authorized users can analyze how their brand appears across AI answer engines and manage their AthenaHQ workspace from Claude. The plugin's account context capability covers accessible websites, along with date ranges, authorized user lookups and credit usage.